**Why D6 and D8 stay empty**

Filling in D6 of an 8D corrective action report ahead of time would create a false record of verification. D6 and D8 depend on a real-world outcome and a human signature, so they are left as structured placeholders with no content, even if someone asks to "fill it in completely". The other sections, D1 through D5 plus D7, are written from the evidence, with the ranking and uncertainty preserved in D4. Neither thin evidence nor an unresolved tie stops an unblocked report from being produced. This is how root-cause-capa, in Anthropic's Claude for Manufacturing plugin, drafts the 8D.